A Claude Code session routed through Microsoft Foundry, Amazon Bedrock, or Google Cloud's Agent Platform can't use Remote Control, the feature for continuing a local session from another device. Neither can a session whose `ANTHROPIC_BASE_URL` sends traffic to an LLM gateway, a proxy, or any other host besides `api.anthropic.com`, and a claude.ai sign-in doesn't change that. Remote Control needs a direct path to the Anthropic API, so each of these setups produces "Remote Control is only available when using Claude via api.anthropic.com".